The volunteer coordinator of a food bank has four headings ready, such as where to sign in and where to park, each with one line of explanation. He wants them animated in a video for new helpers, and he wonders what he has to provide and what he will get back.

With the MegaScenes Video Generator plugin added to Claude, the relevant component is motion-title-cards. Its instruction reads: "Use when the person wants animated text cards as a finished MP4: render their supplied titles and supporting sentences with MegaScenes and give them the file link." The coordinator supplies the wording himself: his headings are the titles and his explanatory lines are the supporting sentences. The component tells Claude to render that text with MegaScenes and then hand him a link to the MP4 file.